"Not reported in this document" is the phrase that the Claude Haiku 5.5 sub-agent for Q3 FY2023 wrote in the sample output of the Claude Cookbook recipe "Using Haiku as a sub-agent". The sub-agent, a model call extracting data from Apple's quarterly PDF, used it to mark content that the PDF did not contain. It appeared under the heading for key contributors to changes in net sales, and again under forward-looking commentary, product launches or guidance.